**Recovering a running total after Claude Code crashes**

A crashed Claude Agent SDK session may leave zeroed cost fields or no final result, but a running total often arrived earlier. Streaming input mode emits a result after each user turn, so keeping the last good one preserves the total up to that point. Check first that such a result exists and that it did not come from a `/clear` turn, which reports only the reset. If both checks pass, step one of crash recovery applies: use the result of the turn before the crash. Otherwise, add up usage from assistant messages.